**Fields in the Claude Tag Vercel connect form**

The connect form for the Claude Tag Vercel connector has two fields. **Claude's access token** takes the access token created in Vercel. **Allowed websites** comes preset to `api.vercel.com`. An admin reaches the form by clicking **Add** and selecting **Vercel** under **Organization settings > Claude Tag > Claude's connectors**, and saves it by clicking **Connect**.